`offline_access` is the scope value that requests a refresh token in Sign in with Claude (beta). Add it to `scope` in Step 1, the authorization request, after turning on **Offline access** on your app's **Permissions** tab. Extending a scope of "openid email" gives this field in a Python request body:

```python
"scope": "openid email offline_access",
```

With this scope, the approval page asks the user to let your app keep this access without signing in again.